The one-slot-per-artifact rule keeps each output in a single place in the full report viewer of `/claude-api hillclimb`, the workflow that improves a Claude app against a fixed eval. Normally the viewer gives fenced `html`, `svg` and `json` blocks in an assistant turn an inline-render toggle. Once a trace turn has `attachments`, that toggle is suppressed for the fenced blocks in the turn's text. The runner therefore lists the output in `attachments` one time, and the response text remains plain source.